**Confirming a proxy problem in the runner's log**

To verify that a proxy is why Claude never answered in a Claude Code self-hosted environment (public beta, Team and Enterprise plans), use a runner on v2.1.287 or later at the default `--log-level info`. Earlier versions write the evidence later or omit it. After the default 15 minutes of `--startup-timeout-min`, the session is stopped, marked by a line with `no child output for` that ends in `— releasing`. A few lines on, after `finished: interrupted`, come the mostly untimestamped lines you need, which log collectors may show out of place. Find them by searching for `SDKStartup: SSE`.